**Q: Has Anthropic's material ever pointed to a particular Voyage AI embedding model, with any numbers behind it?**

Yes. An embedding model turns text into vectors that a retrieval system can search, and a reference answer in the evaluation of the Claude Cookbook's retrieval augmented generation guide, published July 2, 2024, recommended Voyage AI's `voyage-code-2`. According to Voyage AI, the model performed 17% better than alternatives. The same reference answer added that `voyage-code-2` achieved state-of-the-art results on general-purpose corpora. The 17% figure was Voyage AI's own claim as reported then, and the recommendation reflects the Claude documentation as it stood in mid-2024.